Managers at a fitness studio franchise click a button in an internal portal to switch on Claude's class-booking tools for their Slack channel. Some click twice, and the developer wonders what the second request does.

The tools are a Claude Tag Bundle, a named set of access, and each attachment is a Bundle target. Attaching a Bundle again in the same place, whether a channel or a workspace, returns the Bundle target that already exists. In the Python SDK, running this call a second time prints the same target ID:

```python
import anthropic

client = anthropic.Anthropic()

target = client.beta.organization.claude_tag.bundles.targets.create(
    "capp_011CZkZjLP1cWxj5EtMmdgbq",
    target={
        "type": "slack_channel",
        "slack_channel_id": "slch_011CZkZmRt4vNq8sHbYw2KdX",
    },
)

print(target.id)
```

The portal can show the returned target after either click. The Claude Tag API is in beta, and only Claude Enterprise organizations can use it.